A conference organizer gives Claude a large job with many parts and wonders whether it will be handled by a single worker going through the parts one after another.

It will not always work that way. For complex work, Claude Cowork may spin up multiple sub-agents running in parallel, meaning that several helper agents work at the same time. Anthropic's Claude Cowork product guide describes this as something that may happen, and it ties it to complex work, so she should not expect it on every request. While the task runs, Claude walks through what it is doing at each step and surfaces its reasoning. She can follow along and jump in mid-task if the work heads in the wrong direction.